**Claude.ai shows me more models than the PowerPoint add-in does. Is my install broken?**

A shorter list can be normal. Claude for M365, which includes Claude for PowerPoint, offers a curated subset of Claude models, the ones that work best for Office tasks. Your organization's model access settings apply too, so a model shows up in the add-in only if your role permits it.

The rule changes if you connect through Amazon Bedrock, Google Cloud Vertex AI, Microsoft Foundry, or an LLM gateway. In that case the list comes from that platform and your admin's configuration instead of your Claude.ai model access settings. The support article "Manage model access for your organization" explains how those settings interact with each product.